The tool call test, part of the setup page for MCP tunnels in Claude Enterprise, decides when a certificate option change may enter its second phase. The first phase adds a second install that uses the new option. The second phase moves added hosts, removes the first install if it wasn't removed early, and adds back any hosts that were removed. None of that second-phase work continues until the second install has passed the test.